**Q: Our clients and video production partners send us files constantly. I heard that Lena, the Extuitive plugin for Claude, lets them upload directly so I don't have to be the middleman. Is that true?**

Yes. Lena's Claude marketplace listing gives two ways to get assets in. You can upload them yourself, or you can send one-time upload links to clients and production partners. Either way, the listing says the files land in your shared library and in your ad account, ready to publish. The links are one-time upload links, which you send to the client or partner who has files to deliver. Lena is Extuitive's connector for paid social on Meta, meaning Facebook and Instagram.